A developer building a trip-planning assistant logs each API request as its own exchange. One traveler's question about the weather in Paris produces two requests, and she wonders whether Claude sees two conversations.

In the Claude API, a tool loop with thinking (the reasoning Claude can do before it answers) is a single assistant turn, no matter how many requests it needs. The user message that carries tool results continues that turn. Only Claude's full response ends it.

```text
User:      What's the weather in Paris?
Assistant: [thinking] [tool_use: get_weather]
User:      [tool_result: 20°C, sunny]
Assistant: [thinking] [text: It's 20°C and sunny in Paris.]
```

Both assistant lines above belong to the same turn. She should therefore group her requests from the traveler's question through the final answer, and hold one thinking setting across that whole span.